# Reading an executor log, call by call

Below are three calls from a hypothetical session in which `claude-opus-5-5` attaches a photo to a public bug-report form through the browser use tool (`browser_toolset_20260801`). The executor is the application code that carries out each call. The session holds no credentials, and the application has enabled the optional members `file_upload` and `javascript_exec`, both off by default.

**Call 1: `close_tab`, input `{"tab_id": "tab-1"}`.** `close_tab` and `switch_tab` require `tab_id`, whereas `new_tab` and `list_tabs` take no input. Success for any of the four means exactly one `browser_state` block, without text or an image:

```json
{
  "type": "browser_state",
  "tabs": [
    { "tab_id": "tab-2", "title": "Report a bug", "url": "https://example.com/report", "active": true }
  ]
}
```

**Call 2: `file_upload`.** The `tool_use` block includes these fields:

```json
{
  "name": "file_upload",
  "toolset_name": "browser",
  "input": {
    "target": { "type": "ref", "ref": "ref_7" },
    "paths": ["/srv/task/uploads/crash.png"],
    "tab_id": "tab-2"
  }
}
```

The target is a reference to the `<input type="file">` element. A coordinate isn't accepted, since the call depends on the element's identity. Setting files on the element directly is more reliable than driving a native file chooser. Before acting, the executor resolves the path through symlinks and `..` segments and confirms it lies inside `/srv/task/uploads`, an allowlisted directory that contains only this task's files and is not the download directory.

**Call 3: `javascript_exec`.**

```json
{ "text": "document.querySelector('input[type=file]').files.length", "tab_id": "tab-2" }
```

The executor evaluates the code in the page's context and returns the last expression's value as text, here `1`. The input is an expression with no `return` statement. The executor logs the code, keeps the domain allowlist in force, and treats the value as untrusted.